**"Ask your IT administrator to put every Claude setting in this Mac's machine profile"**

This launch message in Claude Desktop, seen on Macs managed for Claude for Government, means the Mac has a user-level profile that sets keys the computer-level profile doesn't. Claude Desktop versions earlier than 19.9903.0 show a box instead, which begins "Claude's settings on this Mac need attention from your IT administrator". Either wording has the same two remedies: copy those keys into the computer-level profile, or remove the user-level profile. Then fully quit and reopen the app.